A small-business lending app shows the same loan agreement to two audiences: borrowers want a short plain-language overview, and in-house counsel want detail in proper legal terms. The developer wonders whether that takes two separate systems.

The prompt is where Claude's summarization style is set. With a model such as Claude Opus 5.6, Anthropic's recommended starting model for legal summaries, edits to the prompt can steer three things: how verbose the summary is, how much technical terminology it contains, and whether it is a higher-level or lower-level account. The app can keep two Python prompt strings, where `text` is the agreement:

```python
borrower_prompt = f"Summarize this loan agreement briefly, at a high level, in plain language:\n{text}"
counsel_prompt = f"Summarize this loan agreement in detail, using legal terminology:\n{text}"
```

Either string is sent as the user message in a Claude API request.